The `review-responses/` path sits inside the folder that carries your Anthropic organization ID, in a Google Cloud customer-owned storage bucket for Enterprise Frontier Safeguards (beta). It receives your team's response files. Those files are the single exception to a firm rule about that folder: no other object in it may be added, changed, moved or deleted.